**One-session settings in Claude Code**

A one-session setting in Claude Code is a value you set at startup to try it without saving it. Three mechanisms provide one:

* The `--settings` flag passes a key as JSON.
* Some keys have a flag of their own: `--model` for `model`, and `--effort` for `effortLevel` and `modelSettings`.
* A key's paired environment variable can be exported before you run `claude`, for example `ANTHROPIC_MODEL` for `model`.

`--settings` can't set `Managed` or `Global config` keys, or certain user keys such as `prependPlugins`.